A smart-home startup's agent code raises an exception whenever a tool request arrives under a name it has no handler for, which kills the worker. Anthropic's orchestration mode example answers such requests instead. In its Python subagent loop, every `tool_use` block receives a matching `tool_result`, and an unrecognized name is reported as an error:

```python
for block in response.content:
    if block.type != "tool_use":
        continue
    match block.name:
        case "report_findings":
            report = json.dumps(block.input, indent=2)
            output, is_error = "Findings recorded.", False
        case "bash":
            output, is_error = handle_bash_block(block)
        case _:
            output, is_error = f"unknown tool: {block.name}", True
    tool_results.append(
        {
            "type": "tool_result",
            "tool_use_id": block.id,
            "content": output,
            "is_error": is_error,
        }
    )
```

`tool_use_id` carries `block.id`, tying each result to its request. `handle_bash_block` runs the shell command locally and returns output plus an error flag. All results go back in one user message, `{"role": "user", "content": tool_results}`, unless `report_findings` was called, which ends the loop.